Instructions, in Claude for Excel and Claude for PowerPoint, handle persistent, app-level preferences that should always apply. Anthropic's examples are always using the firm's number formatting in Excel, keeping PowerPoint bullets to one line, and flagging cells that reference hardcoded assumptions. A user can set instructions once, and they are then applied automatically without additional prompting. Claude can also help write and edit them.